# What a customer with their own EFS bucket needs to be told

Enterprise Frontier Safeguards (EFS) on Claude Platform lets a company's customer hold the Amazon S3 or Google Cloud Storage bucket used by a workspace linked to that customer. Two kinds of EFS data are involved, Transcripts and Safety Cases. Once the linked workspace exists, the company serving the customer has four things to pass along.

The first concerns responsibility for Safety Cases. Anthropic sends the customer no notification when one is raised, and the serving company cannot answer on the customer's behalf. The customer therefore sets up alerts for new files and replies by means of a response file. On Google Cloud Storage, that file belongs in the customer's own folders.

The second is about delay. New objects can take some time to show up in the bucket, on Amazon S3 and on Google Cloud Storage alike, so an empty listing right after a request does not settle whether delivery works.

The third is a deadline. Each Safety Case has a response period of 7 days. A customer who needs longer tells the serving company, and does so before those 7 days run out.

The fourth is about content. On Claude Platform, the customer's Transcripts omit four parts of the serving company's setup: its system prompt, its tool definitions, its MCP server definitions, and its output schemas. A customer reading their Transcripts should expect those pieces to be absent.